Which of the tweaks to a morning news-digest app is earning its place? The developer's table lists only seconds, so nobody can tell, and nobody can see what the faster Claude API setup costs or whether the summaries got worse.

A latency result carries four figures: seconds, quality, cost per task, and the number of runs behind it. Under the result goes what every kept change contributes, and the form depends on how the testing was done. Where each change was measured alone, its contribution is its own measured ratio, labeled as measured alone. After a search over configurations, the contribution is how the result moves when that one change is removed and the rest stay. No billed run is made just to fill in the report, so the table is built from runs the work already produced.